Omar's colleagues find their coding sessions on their phones automatically because an admin made that the company default, yet his never appear. His shell profile exports `DO_NOT_TRACK`, added long ago.

That variable explains the difference. When only `DISABLE_TELEMETRY` or `DO_NOT_TRACK` is set, Claude Code does not auto-connect sessions to Remote Control, its link to claude.ai/code and the Claude app, through the organization's admin default or through Claude Code's own default.

Omar first confirms that his Claude Code version meets the requirement for these variables, then checks whether his organization requires Trusted Devices. If it doesn't, he runs `/config` and turns on **Enable Remote Control for all sessions**. If something else blocks Remote Control, such as `CLAUDE_CODE_DISABLE_FEATURE_FLAGS` or an LLM gateway, he checks the Remote Control requirements first.